**`CLAUDE_CODE_AUTO_MODE_SERVER` in Claude Code**

`CLAUDE_CODE_AUTO_MODE_SERVER`, set to `1`, made auto mode use the platform's server-side classifier on Bedrock, Vertex and Foundry, as of Claude Code 2.1.273 (September 15, 2026).

```
CLAUDE_CODE_AUTO_MODE_SERVER=1
```

Without it, auto mode on those three platforms used the local classifier, which that release made the default. The new default was announced as holding "for now", so it describes 2.1.273 and was not presented as permanent.